# Alter Domus and the Document Load of Private Markets Administration

Alter Domus is a large financial services company in the EMEA region that administers private markets funds for asset managers and investors around the world. For each fund, it runs the accounting, the reporting and the investor servicing. Its more than 7,000 people spend much of their day reviewing, creating and editing documents, including capital calls, distribution notices, capital account statements and the policies that govern how each is handled.

Anthropic's customer case study on the company, "Driving Growth in Private Markets with Claude and Amazon Bedrock," describes how manual processing held back growth before Alter Domus adopted Claude. Each capital call, distribution and quarterly valuation arrived as a document that a person had to read, key and check before anything could move, and every new fund brought more of them. Finding answers was slow as well. Policies, procedures and client guidance were spread across different systems, funds and jurisdictions, so specialists spent longer locating the right answer than acting on it.

The company's rationale for adopting AI followed from these problems: let Claude process more of the documentation so that experts could spend more of the day on clients. According to the case study, the resulting AI platform is built on Claude and runs on Amazon Bedrock, with AWS as the partner.

Alter Domus built two capabilities with Claude, and each corresponds to one of the two problems. DomusAI is an internal AI assistant for the questions that people ask. A document processing engine handles the financial documents that arrive.